**When someone else's plugin has a path problem**

A person who only installed a Claude Code plugin, and doesn't maintain it, should pass certain path errors on to whoever wrote the plugin. Correcting a server file's path or replacing a symlinked manifest is maintainer work. Reporting to the author is the step for two messages: `path not read`, shown when an MCP or LSP server file was skipped, and `Plugin not loaded: its manifest ... was not read`, shown when the plugin's `.claude-plugin/plugin.json` couldn't be confirmed inside the plugin.